**I'm reading through the email-agent demo in anthropics/claude-agent-sdk-demos and want to follow one action from start to finish. What steps run when an action is executed?**

The work happens in `ActionsManager.executeAction(instanceId, context)`, a TypeScript method from the demo's Actions Specification (v2). It first looks up the instance, meaning the specific action that the agent created with its parameters filled in. Then it finds the matching template through `instance.templateId`, logs the action's label and calls the template's handler:

```typescript
context.log(`Executing action: ${instance.label}`);
result = await template.handler(instance.params, context);
```

The handler receives the instance's stored `params` and the same `ActionContext` object that you passed in. `executeAction` records the run in the execution log and returns the `ActionResult`.